**Self-test: spot the flaw in each Agent Skill**

Each item describes part of an Agent Skill, a directory containing a `SKILL.md` file plus optional reference files and scripts that Claude reads or runs. Identify the problem before reading the answer.

**1.** `SKILL.md` links to `advanced.md`, which links to `details.md`, where the real instructions live.
*Answer:* The references are nested. Putting extra detail in separate files is right when needed, but file references should be just one level deep, so `SKILL.md` should link to `details.md` itself. Progressive disclosure, the loading of files only when a task requires them, has to be used appropriately.

**2.** A bundled script crashes on a missing field, and the instructions tell Claude to work out what happened.
*Answer:* The script defers to Claude when it should solve the problem. Its error handling should be explicit and helpful, like this message: "Field 'signature_date' not found. Available fields: customer_name, order_total, signature_date_signed".

**3.** An undocumented script sets a limit to 47 with no explanation.
*Answer:* There are two faults. The number is a "voodoo constant", a value that nobody has justified, and the script lacks clear documentation.

**4.** A workflow applies a batch of destructive changes directly to the original files.
*Answer:* A critical operation needs a validation or verification step. The plan-validate-execute pattern supplies one: Claude writes a structured plan, a script validates it, and execution follows.

**5.** For a task where output quality is critical, the workflow produces a result once and ends.
*Answer:* A feedback loop is missing, and quality-critical tasks should include one.

**6.** The author wrote two evaluations and tested only with Sonnet.
*Answer:* The minimum is three evaluations, and testing should cover Haiku, Sonnet and Opus, along with real usage scenarios.